**Q: An older blog post told me `/v1/organizations/cost_report` is the way to report Claude spend. Starting a fresh project, is that still the best pick?**

For a new integration, use the Usage and Cost Analytics API instead. `/v1/organizations/cost_report` and `/v1/organizations/usage_report/messages` make up the Usage and Cost API, which is a legacy API supported for Claude Console organizations. The Usage and Cost Analytics API reports usage and cost with more grouping and filtering dimensions than the legacy one; note that it is in beta. Teams with an existing integration on the legacy API can migrate it to the Analytics API. Claude Enterprise organizations can't use the legacy endpoints at all, and they call the Analytics API with an Analytics API key.